**How to provision and run the Slack × Claude Managed Agents quickstart**

These steps apply to `managed-agents/slack` in the anthropics/claude-quickstarts repository, a bridge that lets a Claude Managed Agent reply to Slack mentions. Provisioning uses the `ant` command-line tool, version 2.0 or later.

**1. Authenticate.** `ant apply` needs either `ant auth login` or an exported `ANTHROPIC_API_KEY`. A key stored only in `.env` will not be picked up, because the command does not read that file.

```bash
ant auth login
```

**2. Apply the resource files.** Run this from the quickstart directory:

```bash
ant apply --yes agents environments
```

The command creates the agent from `agents/slack-assistant.md` and the environment from `environments/slack-assistant.yaml`. Their IDs are written to `claude-lock.json`, the file that `src/resources.ts` reads. On later runs, file edits are pushed onto the same resources.

The quickstart's CLAUDE.md, which holds Claude's instructions for this project, explains the arguments. The directories should be named rather than passing `.`. The `--yes` flag is there because Claude has no terminal for the confirmation prompt, and `--dry-run` is the option for showing the plan first.

**3. Stop if the command refuses.** Output containing `refusing to apply` means a resource was changed or archived in the Console. CLAUDE.md directs Claude to show the user the reason before reaching for `--force`.

**4. Start the server.**

```bash
bun run dev
```